A small publisher runs an older web app that manages its article archive. The app accepts a `_method` parameter and treats the request as whichever method that parameter names. Tomasz, who looks after the server, filters agent traffic by the method on the request line, and he suspects that this misses something.

It can. His filter is a request hook for Claude Code's self-hosted Agent Proxy: an executable named `request` that reads each request on standard input and blocks it by exiting 2. Hook rules should match what the server routes on. For a host that honors a `_method` parameter, match the rule to how that server reads the parameter, so Tomasz first finds out how his app reads it. Because the rule checks a parameter, the hook should also block any query that repeats that parameter.